**Support thread: "uv is there, so why is openpyxl missing?"**

**Ticket.** My agent runs on Claude Managed Agents (beta) in a `cloud` environment. It builds a monthly spreadsheet, and my instructions tell it to use Python 3.13. This command fails on the import:

```bash
python3.13 -c "import openpyxl"
```

The interpreter starts and uv is present, so I assumed that the libraries were as well.

**Reply.** The cloud sandbox, the Anthropic-hosted Linux container where your agent works, has four Python versions: 3.10, 3.11, 3.12 and 3.13. The common libraries were installed for one of them, the default, which is 3.11 and answers to `python3`. The others run under their own commands but come without those libraries. This works:

```bash
python3 -c "import openpyxl"
```

The default interpreter has NumPy, pandas and Matplotlib for data, and openpyxl, python-docx, python-pptx and pypdf for documents. pip, uv and Poetry are the Python package managers in the sandbox. Their presence says nothing about which libraries a given interpreter already has.

**Follow-up.** Thanks. The spreadsheet also needs converting to another format, and the numbers come from a Java exporter. Do I need to add software for either?

**Reply.** Both are covered in cloud sandboxes. LibreOffice is installed in headless form (no graphical window) to convert Office documents, and `pandoc` handles general document conversion. Java is OpenJDK 21, with Maven and Gradle for builds. If the exporter has a PHP front end, PHP 8.3 and Composer are there as well. A self-hosted sandbox is different, because it has only what your worker provides.